# Glossary: credentials and reading APIs for Claude administrators

**Claude Console organization.** An organization for building with the Claude API, managed by hand in the Claude Console.

**Claude Enterprise organization.** An organization for using Claude apps such as claude.ai, managed by hand from Organization settings in claude.ai.

**Admin API keys and tokens.** The credential that a program presents to manage an organization. This credential category serves both organization kinds. In a Claude Console organization, a Console Admin API key manages the whole organization, and only admins create one. In Claude Enterprise, an Enterprise Admin API key manages the organization through the APIs that its scopes cover.

**Usage and Cost Analytics API.** The interface that reports token usage and cost. Like the admin credential, it is available whether the organization is Claude Console or Claude Enterprise.

**Analytics APIs.** A set of APIs with a similar name and a different subject. A program that needs figures on Claude Code use calls them. They also report how people use Claude in Claude Enterprise.

**Compliance API.** The API through which code reads activity records, which makes it the tool for auditing what happened in an organization. In Claude Enterprise it additionally reads chats and files. For a Claude Console organization, timing matters: a Console Admin API key can read activity records through it when the key was created after the Compliance API was turned on.

**Parent organization.** The container that a company with Claude Enterprise normally has for its linked organizations, which can be of either kind. The Compliance API is one of the features turned on once for the parent, and it then applies to every linked organization. A Claude Console organization can also stand alone, without a parent.